**Claude's structured outputs are marked "qualified" for ZDR. Qualified how?**

The qualification for Zero Data Retention (ZDR) concerns the schema. When you use structured outputs on Claude Platform, your prompts and Claude's outputs are not stored. The JSON schema is the only thing cached, and it stays cached for up to 24 hours since its last use. The period is measured from the most recent use, not from the first. Restrictions also apply to Covered Models. These terms cover both structured outputs features: JSON outputs (`output_config.format`), and strict tool use (`strict: true` on tools), which is included because it runs through the same grammar pipeline.